**Pilot retrospective: why large files behaved differently after enforcement**

*Background.* A Claude Enterprise organization piloted file checks, the Inference hooks beta in which an AI security server allows or denies a claude.ai upload before it is stored or reaches Claude. The pilot ran in shadow mode first.

*Observation.* During shadow mode, members attached very large files to chats without trouble, and the server's logs held no file frame (the request that a file check sends) for them. After the team left shadow mode with **Check files** and **Enforce verdicts** on, some members saw similar uploads refused, again with nothing in the server's logs. Other members could still upload them.

*Explanation.* The organization's size limit comes first in a file check, ahead of the step where Anthropic reads sensitivity labels. A file over the limit never generates a file frame. By default Anthropic refuses it, but not in shadow mode, not outside the rollout percentage, and not under **Allow with no check**. In those three cases the file passes unchecked. The large uploads that still succeeded fell outside the rollout percentage.

*Corrections to the team's assumptions.*

1. Turning on **Check files** is not sufficient for a verdict to decide an upload under the standard flow. **Enforce verdicts** must also be on, shadow mode must not apply, and the upload must be inside the rollout percentage. **Limit by role** applies too.
2. Server logs don't list every file. File checks cover some uploads on claude.ai, not every Claude product or every route by which content reaches Claude, and an upload type that isn't listed as covered might not be checked.
3. The feature is not a hard boundary. A member who sets out to get around it can do so.